Write access limited to Beautiful.ai staff admins, along with curation, is how a Claude marketplace listing characterises one connector's shared knowledge base. The same connector's tool list includes `list_shared_knowledge_notes`. The listing in question is for Beautiful.ai MCP, the connector that builds and edits presentations for the Beautiful.ai plugin.